Marisol runs operations at a regional food bank and has just been asked to bring Claude to the staff. She has a list of loose tasks but no order for them, and her team can only spare a few hours each month.

The Claude for nonprofits partnership success guide for admins gives her a structure. It organizes the launch and growth of Claude at an organization into four phases. Foundation covers technical setup and access. Activation covers first users and early wins. Acceleration covers scaling and integration. Expansion covers advanced use cases and impact.

Marisol can sort her tasks under those four headings and begin with Foundation. Her limited hours are not an obstacle, because the framework is flexible and self-paced: a team moves through the phases at whatever speed works for it.